Priya builds dispatch software for a courier firm. Her Kotlin code is meant to look up weather when Claude asks, but she is stuck on the first line: how does she get at the state code or coordinates that were sent in?

In a Model Context Protocol (MCP) Kotlin SDK tool handler, the lambda passed to `server.addTool`, the values arrive in `request.arguments`. A string is read through `jsonPrimitive?.content`, and a number through `jsonPrimitive?.doubleOrNull`:

```kotlin
val state = request.arguments?.get("state")?.jsonPrimitive?.content
val latitude = request.arguments?.get("latitude")?.jsonPrimitive?.doubleOrNull
val longitude = request.arguments?.get("longitude")?.jsonPrimitive?.doubleOrNull
```

Either kind of expression can come out null, so Priya's handler checks for missing values before using them:

```kotlin
if (latitude == null || longitude == null) {
    return@addTool CallToolResult(
        content = listOf(TextContent("The 'latitude' and 'longitude' parameters are required.")),
        isError = true,
    )
}
```

After that check, both coordinates can be passed to her forecast lookup.